Two servers at a farm cooperative have lost their certificate folders, and there is no current backup. The developer of the grain-pricing assistant has made fresh folders and stored the connect token again, and now needs to know what goes on each machine.

In this rebuild of `data/` for a Claude Enterprise MCP tunnel on Docker Compose, the answer depends on the certificate option and the host:

| Case | Action |
|---|---|
| Certificate authority (CA) that setup created | Run setup with a new token on the first host |
| Your own CA | Copy it in on the first host |
| Your own server certificate | Copy it in on any host |
| Added host without your own server certificate | Copy the certificate from the first host instead |

The cooperative's CA was created by setup. The developer runs setup with a new token on the first host only, and the added host gets a copy of the certificate.